Does exhaustive, multiagent work on the Claude API depend on a secret effort tier or a beta header for effort? It needs neither. The documented effort values are the only ones that exist, and effort placed at the top level of a request works without a beta header. Anthropic's Python example of an orchestration mode, the session-level switch for fanning tasks out to parallel subagents, follows this path with `claude-opus-5-6` and stores its choice in one constant:

```python
EFFORT = "xhigh"
```